Tomas works in business development at a logistics company and spends his days looking for firms to partner with. A colleague in corporate strategy is hunting for companies to buy. Tomas has heard of a Claude plugin for private markets research and assumes that it is meant only for investors.

The CB Insights plugin for Claude names a wider audience than that. Its listing in the Claude marketplace says it is built for three groups: corporate strategists seeking acquisition targets, VCs (venture capitalists) screening deal flow, and business development teams looking for new partners. Tomas belongs to the third group and his colleague to the first.

What the three groups share, in the listing's terms, is work that involves private companies. If the prospective partners and acquisition targets are privately held, both colleagues fit the described audience, and either can use the "Add to Claude" link on the listing.